**Questions and Answers on Judgment Calls in the ic-memo Skill**

The `ic-memo` skill in Anthropic's `anthropics/financial-services` repository drafts memos for a private equity investment committee (IC). It gives Claude rules for the moments when a draft could go wrong.

**What happens when the purchase price, financing or a returns scenario has not been provided?**
Claude is instructed to ask for the missing input. The skill prefers a question to an assumption about deal terms or returns.

**Should a memo soften a serious risk to strengthen the deal's case?**
No. The skill says risks should not be minimized, reasoning that IC members will uncover them regardless and that credibility matters. Memos are meant to be factual and balanced, with an honest account of both the bull (optimistic) and bear (pessimistic) cases.

**Where does a risk that could kill the deal go?**
It belongs in Risk Factors, a 1-page section that flags any deal-breaker risks. The same page orders key risks by severity and likelihood and pairs each with mitigants.

**Which figures must agree?**
Financial tables should tie. Claude is told to confirm that EBITDA (earnings before interest, taxes, depreciation and amortization) bridges, that sources & uses (S&U) balances, and that the returns math is consistent.

**How does the memo conclude?**
The last section, Recommendation, makes a clear call from three options: Proceed, Pass or Conditional proceed. Key conditions or next steps accompany the call.